Dmitri, a site reliability engineer, is on call when an access-provisioning job fails with HTTP 403. The job's handler labels every 403 as "forbidden" and throws the response body away, which leaves him with nothing specific to put in the incident ticket.

The failing request is the Claude API's Create Workspace Member call (`POST /v1/organizations/workspaces/{workspace_id}/members`), which adds a user to a Workspace. One of the error codes that this endpoint can return is `sandbox_egress_restricted`, and it comes with HTTP status 403. The code is the value of `error.details.error_code` in the response body, so the handler must keep the body and read it:

```bash
jq -r '.error.details.error_code' response.json
# sandbox_egress_restricted
```

Dmitri updates the job to log that value next to the status. General HTTP errors remain possible on this endpoint too, so the handler keeps a fallback branch.